Staff at an escape room chain paste Claude's guidance from three admin levels into a shared note to guess what it follows in the bookings channel on Slack. A Python developer wants a command that prints the real text.

The Claude Tag API provides it. The API is in beta and available only to Claude Enterprise organizations; put an Enterprise Admin API key with the `read:claude_tag` scope in `ANTHROPIC_API_KEY`. Pass the channel's `slch_` ID, found with a lookup by Slack ID, as the first argument to `retrieve`, and add `include_inherited=True` as a keyword argument:

```python
import anthropic

client = anthropic.Anthropic()

channel = client.beta.organization.claude_tag.slack_channels.retrieve(
    "slch_011CZkZmRt4vNq8sHbYw2KdX",
    include_inherited=True,
)

print(channel.settings.instructions)
```

The values that apply are on `channel.settings`. Instructions join the text from every level, so the printed string is the combined guidance.